**Organizing for discovery in Agent Skills**

Organizing for discovery means arranging an Agent Skill's files so that Claude can locate them. Three conventions apply:

| Convention | Use | Avoid |
|---|---|---|
| Path separators | forward slashes, as in `reference/guide.md` | backslashes |
| File names | `form_validation_rules.md` | `doc2.md` |
| Directories | `reference/finance.md`, `reference/sales.md` | `docs/file1.md`, `docs/file2.md` |

Names should indicate a file's content, and directories should be structured by domain or feature.